**Trailing `text` and a pending server tool call (Claude API)**

A `text` block following the `tool_result` blocks in a user message has a side effect when the preceding assistant turn also called a server tool (one Claude runs itself) that has not yet produced its result block. The text ends the turn early. For a server tool that Claude called directly, the request then fails with a 400 error that names the unresolved server tool. Replying with `tool_result` blocks alone avoids this.